Before shipping a garden-planning assistant, a product developer has a worry: her weather lookup reports only the present moment, yet users ask about tomorrow. She wants to see whether Claude notices the gap.

Summarized thinking on the Claude API shows how Claude interprets a tool result. She sets `thinking={"type": "adaptive", "display": "summarized"}` on the follow-up request that carries the result, then reads the thinking block with the Anthropic Python SDK:

```python
for block in response.content:
    if block.type == "thinking":
        print(block.thinking)
```

The Claude Cookbook example shows what this can reveal. Asked about an outdoor London meetup the next evening, Claude Sonnet 5.5 received 62 and cloudy from the weather tool. Its thinking noted that these were current conditions rather than a forecast for the next evening, and its final answer flagged that limit of the data. At lower effort, adaptive thinking may skip thinking on easy requests; the example used `output_config={"effort": "xhigh"}`.